A label of between 1 and 255 characters is all that a Claude Enterprise organization supplies in the body when it creates an RBAC Group through the Claude API. An empty string falls below the lower limit, and 256 characters exceeds the upper one. The label need not be unique. It goes in the string parameter `name` of `POST /v1/organizations/rbac_groups`, a beta endpoint limited to Claude Enterprise that has no other body parameter.